A developer who wants Claude to work autonomously on a task, and who would prefer a fully managed harness over assembling one, had a new choice from April 8, 2026. The offering included a secure sandbox, tools built in, and server-sent event streaming. Agents were created, containers configured and sessions run through API calls, each of which had to carry the beta header `managed-agents-2026-04-01`. This beta product was Claude Managed Agents.